# Exercise with solution: an invoice-intake agent on Claude Opus 4.8

**Scenario.** An agent running Claude Opus 4.8 at `low` effort extracts fields from batches of invoices, posts progress updates to a bookkeeper as it works, and answers the bookkeeper's follow-up questions. Four observations come back from testing. Explain each and say what, if anything, to change.

1. The prompt asked for a certain date format in the header table. Dates in the line-item tables kept their original format.
2. The output holds the requested fields and nothing extra.
3. Progress updates run too long for the small status area.
4. The bookkeeper finds the replies blunt, and the product's voice is meant to be conversational.

**Solution.**

1. Claude Opus 4.8 reads prompts literally, particularly at lower effort levels, and does not silently carry an instruction from one item to another. State the scope, following the pattern "Apply this formatting to every section, not just the first one." Here that means saying that the date format covers every table.
2. Change nothing. Claude Opus 4.8 does not infer requests that nobody made. This literalism brings precision and less thrash, and it generally performs better for structured extraction, for pipelines that need predictable behavior, and for API use cases with carefully tuned prompts.
3. When the length or contents of user-facing updates miss the use case, spell out in the prompt what an update should look like and supply examples. For this agent, a sample such as "Finished 12 of 40 invoices; one total was unreadable" shows both size and content.
4. Claude Opus 4.8 leans toward a direct style. For a warmer or more conversational product, Anthropic's example addition is:

```text
Use a warm, collaborative tone. Acknowledge the user's framing before answering.
```